With a hackathon demo due in three hours, a student has a secret key for Claude on his university's Microsoft Azure setup and wants a working connection from TypeScript.

The Anthropic SDK for Microsoft Foundry (`@anthropic-ai/foundry-sdk`) fits, since it gives access to the Claude API via Microsoft Azure AI Foundry and supports API key authentication. He stores the key in the `ANTHROPIC_FOUNDRY_API_KEY` environment variable and constructs the `AnthropicFoundry` client with two options: `apiKey` for the key and `resource` for the Foundry resource name.

```ts
import { AnthropicFoundry } from '@anthropic-ai/foundry-sdk';

const client = new AnthropicFoundry({
  apiKey: process.env.ANTHROPIC_FOUNDRY_API_KEY,
  resource: 'example-resource',
});
```

He swaps `example-resource` for the real name. That environment variable is also the default for `apiKey`.